Do not expect a scan verdict in the response when you create a plugin in a Claude Enterprise organization that has content scanning on. The verdict comes later, so `POST /v1/organizations/plugins` in the Plugins API reports `content_scan.status` as `processing`. The plugin's identifying details are determined by what you upload: the files themselves supply `name`, `display_name`, `description`, and `manifest_version`.